Claude Code's hourly limit on artifact comments applies to activity from other editors. An artifact is a live web page published from a session to claude.ai, and activating a thread means sending a comment to Claude in it. After 60 comments or thread activations from other editors on one artifact within an hour, Claude skips their new comments on that artifact. The skipping lasts until that hour's comments age out. It's part of comment watching, which needs Claude Code v2.1.228 or later.